**How a coordinator's roster is declared in Claude Managed Agents**

Claude Managed Agents (beta) lets one agent, the coordinator, delegate work to other agents inside a single session. The set of agents it can call on is its roster. The roster lives in `multiagent`, a top-level field on `agents.create()` and `agents.update()`. Delegation is not configured by adding an item to `tools[]`. The block's type is `multiagent_20261001`, and the roster entries go in `subagents.predefined_agents`, which accepts up to 20 of them. Amazon Bedrock is the exception: there, `multiagent` takes only the older `coordinator` type.

Each entry has one of three shapes:

| Entry | Shape | Meaning |
|---|---|---|
| String shorthand | `"agent_abc123"` | The latest version of a stored agent |
| Agent reference | `{type: "agent", id, version?}` | A stored agent, with an optional version |
| Self | `{type: "self"}` | The coordinator can spawn copies of itself |

Because the roster is part of the coordinator's saved configuration, the platform resolves it from there when a session starts. A call to `sessions.create()` names the coordinator's ID and passes nothing about the roster.

Every agent in the session runs in its own thread, a context-isolated event stream with its own conversation history. The coordinator's thread is handed two delegation tools automatically. With `list_agents` it sees who is on the roster, and with `send_to_agent` it assigns a task to a member or sends that member a message. The developer does not declare either tool and writes no orchestration code; the coordinator decides when to use them.